**New server certificate issued for our Claude Enterprise MCP tunnel, yet a few Helm pods are still sitting in `Init`. And how do I keep the cert from lapsing again?**

Delete each pod that is still in `Init`, so that it restarts; that puts the renewed certificate in use. The Docker Compose counterpart is to copy the new certificate to any added hosts.

To prevent a repeat on an install where the setup component issues the certificate, correct whatever stopped the daily renewal or your manual run. On Helm, read the logs of the renewal CronJob's failed Jobs, and check the `cert-renew` rule in the egress policy. On Docker Compose, check the renewal schedule.